An agent escalates tickets in an external system on a schedule and produces nothing else. On Claude Managed Agents (beta), that run changes outside records, as filing or closing tickets would, so it begins without a rubric-graded outcome. Now suppose the run also writes a report. Doing both kinds of work means the artifact settles the choice, and the run keeps its `user.define_outcome` event. For the records-only version, whether it is a session or a scheduled run, the kickoff event is `user.message`.